For months, Amara sorted automated review results by scanning for the word "Important", fixing those items first and leaving the rest for later. One morning the word was missing from every finding on her payments pull request, and she nearly concluded that nothing serious had turned up.

That reading would be a mistake. Claude Code 2.1.347 (December 14, 2026) changed how the `/code-review` command marks its findings. The "Important" label was removed because any finding with no label is important. The same release put labels on findings about security and on findings about your `REVIEW.md` file.

Amara should therefore treat each unlabeled finding as one that deserves her attention, and use the labels to spot which findings concern security or her team's `REVIEW.md`. Her habit of searching for "Important" no longer finds anything.